Sending a file's name along with its upload and keeping a large file out of memory are two needs with the same answer in the Anthropic Ruby SDK. Instead of reading the contents first, give `anthropic.files.upload` the file's location wrapped in Ruby's `Pathname`. Either goal alone is a reason to use it for a Claude API upload.

```ruby
anthropic = Anthropic::Client.new
require "pathname"

path = Pathname("/path/to/file")
file_metadata = anthropic.files.upload(file: path)
puts(file_metadata.id)
```